**Our codebase summaries keep outgrowing what Claude Opus 4.5 can hold. How much more room would a newer Claude model give us, on both the reading and writing side?**

Counted in tokens, you'd get five times the context and twice the output. Claude Opus 4.5, which is deprecated, has a 200K-token context window (roughly 150k words) and a max output of 64K tokens. All four current models, Claude Fable 5.2, Claude Opus 5.6, Claude Sonnet 5.6 and Claude Haiku 5.5, offer a 1M-token context window and a 128K max output.

Two conditions apply. The max output figures are limits for the synchronous Messages API. And the current tokenizer, introduced with Claude Opus 4.7, fits roughly 555k words in 1M tokens, so the gain in words is smaller than fivefold.